A company that sells a contract-drafting assistant to law firms asks one customer's engineer to create the storage bucket that will hold that firm's data. The engineer's shell points at one AWS region, the command names another, and Terraform quits at once.

That stop is deliberate. The Amazon S3 Terraform setup file for Enterprise Frontier Safeguards (EFS) on Claude Platform puts a precondition on the bucket: the AWS provider's region must equal the `region` variable, or the apply ends with nothing changed. Set `AWS_REGION` and `region` to the region used in the earlier apply. For a first apply, use the region in the Claude Console's command. Without such a command, use us-east-1, which Anthropic recommends.

```bash
AWS_REGION=us-east-1 terraform apply -var "bucket_name=<bucket name>" \
  -var "organization_id=<organization id>" -var "region=us-east-1"
```

When another company supplied the organization id, add `-var "user_profile_id=<your user profile ID>"` unless the file has that value written in.